**What header does `client.beta.memory_stores` actually send?**

*Debugging outgoing traffic from my Claude Managed Agents service. Memory store calls show a different beta value than session calls. SDK bug?*

That's intended. The Anthropic SDK automatically sets the beta header `agent-memory-2026-07-22` on every `client.beta.memory_stores.*` call. This value enables Memory Stores in Managed Agents (a beta product), and on memory store endpoints it takes the place of `managed-agents-2026-04-01`, which is what you see on `client.beta.sessions.*` calls.

You don't need to supply anything for memory store methods. Don't try to make the two kinds of traffic match by adding `managed-agents-2026-04-01` to the memory store calls, because a memory store request carrying both headers returns a 400.